# Questions and answers: `budget_tokens` across Claude models

Extended thinking is the Claude API mode that a request turns on by setting `thinking.type` to `"enabled"` and supplying a fixed `budget_tokens` value. Adaptive thinking, selected with `"adaptive"`, is the mode that replaces it on newer models.

**My calls to Claude Sonnet 4.6 send `"enabled"` and succeed. Is anything wrong?**
The calls go through, but they rely on a deprecated setting. Extended thinking is deprecated on both Claude Sonnet 4.6 and Claude Opus 4.6, so these requests should be migrated to adaptive thinking.

**Can I change only the model name to Claude Opus 5.6 and handle thinking later?**
No. Claude Opus 5.6 belongs to the group of Claude 4.7 and later models, and each of them answers `"enabled"` with a 400 error. The thinking configuration has to be adaptive by the time the request reaches one of these models.

**Should I strip `budget_tokens` from every request in the codebase?**
Leave it in requests to Claude Haiku 4.5 and Claude Opus 4.5. Extended thinking is the only thinking mode those two models have, so the budget stays until the traffic moves to a model with adaptive thinking. Claude Opus 4.5 is deprecated as a model, which is a separate reason to plan that move.

**When I leave Claude Haiku 4.5, does conversation history behave the same way?**
One default differs. Claude Haiku 4.5 strips thinking blocks from earlier turns. Claude 4.6 and later models retain them in the context and charge for them as input tokens.

**What if my requests never set `thinking.type` to `"enabled"`?**
The migration targets requests that carry that value, so yours have no budget to replace.